**Where do cache markers go in a growing chat?**

*Placing them by hand. Which blocks?*

With explicit breakpoints (`cache_control` on individual blocks) in the Claude Messages API, mark the system prompt's text block and, each turn, the last block of the last user message. Pass that message's `content` as a list. In Python:

```python
client = anthropic.Anthropic()

response = client.messages.create(
    model="claude-opus-5-6",
    max_tokens=1024,
    system=[
        {"type": "text", "text": "...long system prompt", "cache_control": {"type": "ephemeral"}}
    ],
    messages=[
        {"role": "user", "content": "Tell me about the solar system."},
        {"role": "assistant", "content": "It has eight planets."},
        {
            "role": "user",
            "content": [
                {"type": "text", "text": "Good to know."},
                {"type": "text", "text": "Tell me more about Mars.", "cache_control": {"type": "ephemeral"}},
            ],
        },
    ],
)
```

Moving the second marker forward every turn caches the conversation incrementally. Earlier messages aren't marked again.